A sign-in older than 18 hours no longer passes the Trusted Devices check for Remote Control, which lets a phone or browser continue a local Claude Code session. When claude.ai or the Claude mobile app prompts for it, confirming with a passkey, Windows Hello, Touch ID, or Face ID resolves the problem. Running `/login` in Claude Code works as well. The message that signals this state reads:

```text
session expired for trusted-device check
```